**Q: My provisioning script for a Claude Enterprise MCP tunnel host runs setup and installs the renewal job. Reuse it as is for host number two?**

Strip out both parts first. On an added Docker Compose host you must not run setup, and you must not schedule certificate renewal there. That host uses the first host's server certificate and certificate authority (CA). When setup issued the certificate, only the first host renews it, and you copy each new one across.

What the new host does need is the Docker Compose prerequisites, including its own IP allowlist entry and outbound connections. It also runs one tunnel client, which counts toward the maximum of three across all installs of the tunnel.